Elena translated a vendor's Cursor setup guide into a Claude Code command and ran it without extra flags. She meant the server to be part of the project's configuration, but she found no entry for it in `.mcp.json`.

Scope decides where Claude Code writes a Model Context Protocol (MCP) server's configuration. The commands that add a server from another client's instructions write to local scope by default, whether the input was a URL, a launch command or an `mcpServers` JSON block. Adding `--scope project` or `--scope user` changes that. Project-scoped entries belong to `.mcp.json`, while local- and user-scoped entries are kept in `~/.claude.json`.

Elena needs the project flag:

```bash
claude mcp add --scope project --transport http example https://mcp.example.com/mcp
```

For a local stdio server, `--scope` goes before the `--` that precedes the launch command.